Two former law school classmates compare notes: one oversees a manufacturer's lawsuits in-house, the other drafts briefs as a firm associate. Both feel Claude's outputs are slightly off and want to know where to look first. The cold-start-interview skill of Anthropic's litigation-legal plugin names the sections of the practice profile (the setup file at `~/.claude/plugins/config/claude-for-legal/litigation-legal/CLAUDE.md`) that each role adjusts most. According to the skill, in-house counsel most often change the severity × likelihood thresholds and the outside counsel bench. Firm associates most often change the case theory, especially the pivot fact, and the house brief style extracted from the seed brief, the sample brief shared during setup. The skill says that when an output feels off, "the fix is usually here."